A bike-share operator's platform team wants a chat alert whenever someone widens what API keys can do in their Claude Console organization. Their workaround is a calendar reminder to open the settings page and look.

The Compliance API's Activity Feed already records this. The setting in question, **Allow API keys to perform sensitive actions**, lets API keys send Admin API requests that can change access, weaken protections, or move data. A change to it appears in the feed under these two names:

```
claude_organization_settings_updated
api_key_sensitive_actions_enabled
```

The second is the update, recorded in the first. The alerting code should watch for an `api_key_sensitive_actions_enabled` update in `claude_organization_settings_updated`. The change is worth noticing, since a leaked key can perform sensitive actions while the setting is on. Its current state shows on the Console's Security page.